**Reading Card: The Four Session Statuses of Claude Managed Agents**

Each session status answers one question and leaves another open. This card lists both.

| Status | What it tells you | What it leaves open |
|---|---|---|
| `rescheduling` | A retryable error has occurred, and the session is ready to be picked up by the orchestration system. | The error itself. |
| `running` | The agent is actively doing work. | How the work will end. |
| `idle` | The agent has stopped and is awaiting input. | Which input it needs. |
| `terminated` | The session has ended, irreversibly, and is unusable. | Whether it succeeded. |

**Movement between statuses.** From `rescheduling` the lifecycle leads to `running`. A session then alternates: it goes `idle` when the agent finishes the current task, and returns to `running` when a new event arrives. Nothing leads out of `terminated`.

**Filling the gap for `idle`.** Read `stop_reason`. The session may want a `user.message` to continue, may be blocked on a `user.custom_tool_result` or `user.tool_confirmation`, or may have paused at its budget cap. All of these report the same status.

**Filling the gap for `terminated`.** Completion and an unrecoverable error both end here, so the word does not mean failure. Fetch the session to learn which one happened.

**Where errors appear.** No status value stands for "error." Errors arrive as `session.error` events in the session's event stream. A retryable error is followed by `rescheduling`, while an unrecoverable one ends the session in `terminated`.